Resuming a session with an empty prompt is how a Claude Agent SDK app rewinds files after the response stream has completed. The empty prompt opens the connection. Two conditions apply: file checkpointing must be enabled on the resumed session's options too, and the rewind method must be called from inside the response loop. The call is `rewind_files()` in Python or `rewindFiles()` in TypeScript, and it takes the checkpoint UUID captured earlier.